The `Anthropic.Exceptions` namespace holds the C# Claude SDK's status exceptions.

| Exception | HTTP status |
| --- | --- |
| `AnthropicBadRequestException` | 400 |
| `AnthropicUnauthorizedException` | 401 |
| `AnthropicForbiddenException` | 403 |
| `AnthropicNotFoundException` | 404 |
| `AnthropicConflictException` | 409 |
| `AnthropicContentTooLargeException` | 413 |
| `AnthropicUnprocessableEntityException` | 422 |
| `AnthropicRateLimitException` | 429 |
| `AnthropicGatewayTimeoutException` | 504 |
| `AnthropicOverloadedException` | 529 |
| `Anthropic4xxException` | Every 4xx |
| `Anthropic5xxException` | Every 5xx |

For a status with no class, such as 402, catch `Anthropic4xxException` and compare `StatusCode`.